A job estimated at four weeks was finished in under four days, which Anthropic's case study counts as a 10x faster modernization. The work was a move from Java 8 to Java 21 combined with a major Spring upgrade, done with Claude. It was applied to the system through which every payment on an Italian payment network passes: the core transaction service at Satispay.